**Conditional Access blocks Claude's Microsoft 365 calls**

Where a tenant's Conditional Access policy demands a compliant or managed device, two things can block the Claude for Government Microsoft 365 connector. Claude Desktop may have used browser sign-in because the broker, which supplies a device-identity claim, was unavailable. Alternatively, the device may fail the grant control that the policy applies. Entra reports both as `AADSTS53000` or `AADSTS53003`. The remedy is to satisfy the Windows or macOS brokered sign-in requirements, verify that the device is marked compliant or hybrid joined as the policy requires, and restart the app. A recurring error calls for **Disconnect** followed by **Connect**.